**Why a claude.ai plugin doesn't satisfy a marketplace dependency in Claude Code**

A plugin loaded from your claude.ai account counts toward a marketplace dependency only for plugins that also load from claude.ai. Any other Claude Code plugin still sees the dependency as missing, even when the names match. Running `claude plugin install <dep>@<marketplace>` in your shell resolves this, and the marketplace copy replaces the claude.ai copy at load time. You'll recognize the case when the `is not installed` message contains `"<name>@synced" is loaded from your claude.ai account but meets a marketplace dependency only for other claude.ai plugins`.